**Order of steps in the example MCP Registry publishing workflow**

The example GitHub Actions workflow for the MCP Registry (in preview) has two phases. First it publishes the underlying npm package: checkout, Node.js setup, install, test, build, and `npm publish`. Only afterward does it install and verify `mcp-publisher`, authenticate, and publish the Model Context Protocol server to the registry.

```yaml
- uses: actions/checkout@v5
- uses: actions/setup-node@v5
  with:
    node-version: "lts/*"
- run: npm ci
- run: npm run test --if-present
- run: npm run build --if-present
- run: npm publish
  env:
    NODE_AUTH_TOKEN: ${{ secrets.NPM_TOKEN }}
```